**`GetASessionSIPURIWithPasscode`**

`GetASessionSIPURIWithPasscode` is the Zoom Video SDK API operation that obtains a session's SIP URI with passcode. Although its name starts with "Get", its HTTP method is POST, not GET. The path ends in `sip_dialing`, and the partner-built Zoom plugin's endpoint inventory lists the operation under the Sessions tag.

```
POST /videosdk/sessions/{sessionId}/sip_dialing
```